On Friday, a developer at a fitness-app company switched off Claude's prompt screening to patch the server behind it. He had once watched screening come back unaided after an outage and expected the same. On Monday the patched server has still received nothing.

Two different states are involved. Inference hooks, which send a Claude Enterprise organization's prompts and tool calls to its AI security server for verdicts, include a circuit breaker that trips on sustained failures attributable to the server. Automatic recovery, in which Anthropic sends background test requests and resumes enforcement on a valid verdict, applies only to those trips.

Turning **Enforce verdicts** off by hand is not a trip. Enforcement stays off until someone turns it back on, and meanwhile the server is never contacted and nothing is inspected. His maintenance checklist needs a last step: turn **Enforce verdicts** on again on the Inference hooks settings page.